**The `rescheduling` status**

`rescheduling` is the status a Claude Managed Agents session (beta) takes on after a transient error. While in it, the session retries automatically, so the retry does not have to be triggered by the application. The contrast is with an unrecoverable error, which ends the session and sets its status to `terminated`. Archiving a session produces `terminated` as well.